A marina's berth-booking system starts a Claude agent from a queue worker whenever a harbour master's spreadsheet arrives. No person sees these runs. The developer has to decide what the worker says when the agent stops and asks before using a tool.

The agent is built on Claude Managed Agents, reached through `$client->beta` in the PHP SDK, and its toolset uses the `auto` permission policy. Under `auto`, a tool call can pause for approval, and the loop that reads the session's events has to reply. A paused call looks like this:

```php
in_array($event->type, ['agent.tool_use', 'agent.mcp_tool_use'], true)
    && $event->evaluatedPermission === 'ask'
```

Since nobody is watching the queue worker, the reply is `deny`, sent with `$client->beta->sessions->events->send()`. The worker must never be written to answer `allow` to every paused call.